Auto-resume does not guarantee a finished structured answer. With `betaAutoResumeMiddleware` in the Anthropic TypeScript SDK, resuming can stop, for instance at a limit such as `maxResumes`, while the answer remains truncated. Unless a complete text block preceded the truncated one, there is no parsed result, whether you called `parse()` or awaited `finalMessage()` on a stream. Check for this case by testing whether `parsed_output` is `null`.